For two years, a chief technology officer has pushed her teams toward common ways of building software. Now that coding agents are arriving, a colleague asks whether that effort still matters or whether it only ever helped people.

Spotify's experience speaks to the question. The company built Honk, a background coding agent that runs on the Agent SDK, and it learned that the same standardization that makes teams effective makes agents effective too. By Spotify's account, then, standardization serves two groups, the engineering teams and the agents.

She can cite this as a lesson Spotify reported about its own work. Niklas Gustavsson, Spotify's Chief Architect & VP of Engineering, shared it in the Code with Claude session "Coding is no longer the constraint: scaling DevEx to teams and agents at Spotify."